**Design note: a small file-management tool on the Anthropic Rust SDK**

*Goal.* Our team wants a command-line tool that manages the files we keep with the Claude API through the Files API, with one subcommand per operation.

*Entry point.* Every subcommand starts from `client.files()`. The Files API in the Rust SDK requires no beta header, so the tool has no header to configure for these calls.

*Subcommand mapping.* The SDK offers five methods on `client.files()`, and the tool mirrors them one to one:

| Subcommand | SDK method |
|---|---|
| `put` | `upload` |
| `get` | `download` |
| `ls` | `list` |
| `info` | `retrieve_metadata` |
| `rm` | `delete` |

*How `get` writes to disk.* The `get` subcommand saves a file that Claude created. It downloads by file ID and then writes the result, awaiting each step:

```rust
client.files().download(file_id).await?.save_to(path).await?;
```

`save_to` replaces anything that already exists at `path`. For that reason `get` takes the destination as a required argument from the person running the tool, and it never falls back to the file's own name. If the tool let that name pick the destination, a download could replace an unrelated local file that happens to share it.

*How `put` reads piped input.* When content arrives on standard input, the tool already holds it in memory, so it builds the upload with `Upload::from_bytes`, giving it the bytes together with a filename, and sets the type with `content_type()` just as it would for a file read by path.